`GET /v1/organizations/analytics/usage_report` (Get Token Usage Over Time) belongs to the legacy Claude Enterprise usage and cost reports in the Claude API. It still returns bucketed token usage, but it is not the endpoint for new work. A new integration should call `GET /v1/organizations/analytics/usage`, which is part of the Usage and Cost Analytics API. For an integration that already uses the legacy endpoint, the guide "Migrate from the Claude Enterprise usage and cost reports" covers the move.